**I thought deprecated parameters kept working. Why would `budget_tokens` fail?**

*A friend told me the thinking budget in the Claude API is "just deprecated", so I left it in our TypeScript code.*

That description fits only two models, Opus 4.6 and Sonnet 4.6. `budget_tokens`, the thinking budget sent as `thinking: {type: "enabled", budget_tokens: N}`, has a different status elsewhere:

- On models older than those, it is how you enable extended thinking.
- On Fable / Mythos 5/5.1/5.2, Opus 4.7 and later, and Sonnet 5 and later, it has been removed, and sending it gets a 400.
- Claude Haiku 5.5 supports adaptive thinking only and also returns a 400 for it.

For Opus 4.6+, Sonnet 4.6+, the Fable / Mythos models and Haiku 5.5, use adaptive thinking, `thinking: { type: "adaptive" }`.